No single maximum covers every list endpoint in the Claude Platform Compliance API, so a value accepted by one may exceed the range of another. An endpoint that receives too large a value responds with status 400 and type `invalid_request_error`, stating its own maximum in the message. One whose maximum is 1000 writes `limit: Input should be less than or equal to 1000`. The parameter to adjust, endpoint by endpoint, is `limit`.